A mobile developer's app gets turned away by a server because of a version mismatch. To find out which versions would work, he has been trying date strings one after another until something is accepted.

Guessing is unnecessary with servers that follow the Model Context Protocol (MCP) specification version 2026-07-28. The rejection, `UnsupportedProtocolVersionError` (code -32022), must carry `data` shaped as `{ supported: string[]; requested: string }`. The `supported` array lists the versions the server accepts, and `requested` holds the version the client asked for:

```json
{
  "jsonrpc": "2.0",
  "id": 1,
  "error": {
    "code": -32022,
    "message": "Unsupported protocol version",
    "data": {
      "supported": ["2026-07-28", "2025-11-25"],
      "requested": "1900-01-01"
    }
  }
}
```

His app can read `supported` from that single reply. Over HTTP, the reply MUST arrive with status `400 Bad Request`.